Command chaining with the Claude API bash tool means that Claude spreads one task over several tool calls, each building on the previous one. Asked to install the requests library, write a joke-fetching script and run it, Claude can issue these commands in turn (script body omitted):

```text
1. pip install requests
2. cat > fetch_joke.py << 'EOF' ... EOF
3. python fetch_joke.py
```

Step 3 finds the file from step 2 because your application runs all three in one bash session, which keeps its state between commands.